**`--aws-sigv4` for Claude count_tokens on Amazon Bedrock**

The curl option `--aws-sigv4 "aws:amz:$AWS_REGION:bedrock-mantle"` signs a request with AWS SigV4, the AWS request-signing scheme used when calling Claude's beta count_tokens endpoint on Amazon Bedrock. Two more pieces go with it. The `--user` option supplies the access key ID and secret access key, joined by a colon, and the `x-amz-security-token` header carries the session token.

```bash
curl https://bedrock-mantle.$AWS_REGION.api.aws/anthropic/v1/messages/count_tokens \
    -H 'Content-Type: application/json' \
    -H 'anthropic-version: 2026-10-21' \
    --aws-sigv4 "aws:amz:$AWS_REGION:bedrock-mantle" \
    --user "$AWS_ACCESS_KEY_ID:$AWS_SECRET_ACCESS_KEY" \
    -H "x-amz-security-token: $AWS_SESSION_TOKEN" \
    -d '{"messages": [{"content": "Hello, world", "role": "user"}], "model": "anthropic.claude-opus-5-5"}'
```